The Decision & Notification subskill of Anthropic's Prior Authorization Review Skill produces two files: the decision record `waypoints/decision.json` and the provider letter `outputs/notification_letter.txt` or `.pdf`. Its closing summary includes review metrics covering turnaround time, review type and confidence level. The user is then offered three choices: view the decision letter, start a new prior authorization (PA) review, or exit.